Setting up Claude Code telemetry export for a Claude Tag channel starts with picking the right cloud environment to edit. Server-managed settings don't configure Claude Tag sessions and can't add domains to an allowlist, so the collector's domain and the telemetry variables must be changed on an environment. The correct target is the shared environment, meaning either the one pinned to that channel or the one the organization has set as its default.